Sending only the storage setting seemed enough to the developer of a parts-lookup tool for elevator technicians, yet the Admin API rejected it with `human_review_on_with_external_storage`.

Enterprise Frontier Safeguards (EFS, in beta) needs Anthropic Human Review off before a workspace uses customer-owned storage, and an attach alone doesn't turn it off. The same request must disable it, as in this Python SDK call:

```python
import anthropic

client = anthropic.Anthropic()

workspace = client.beta.organization.workspaces.update(
    "wrkspc_01JwQvzr7rXLA5AGx3HKfFUJ",
    inference_data_privacy={
        "safeguards_storage": {
            "type": "external",
            "external_storage_id": "estrg_01SDCCSbTxrXDpWc1phhtcfK",
        },
        "human_review": {"type": "disabled"},
    },
    betas=["efs-2026-10-01"],
)
```

The customer's own team then reviews the workspace's Safety Cases. Turning the review off can take up to 2 hours, and until then Anthropic's review team might still review the workspace's data. The first successful attach ties the Amazon S3 bucket to the organization that owns the key or token, which should be treated as permanent.